**Can I run the Zoom Video SDK for web on my server, say during server-side rendering?**

No. The framework-integrations guide in the Zoom plugin's video-sdk skill says the Zoom Video SDK for web, published as `@zoom/videosdk`, must run client-side. The Zoom plugin is a partner-built Claude plugin in Anthropic's knowledge-work-plugins repository on GitHub, made for planning, building and debugging Zoom integrations.

The guide lists this first among the patterns shared across frameworks and says every framework has to deal with it. The work involved varies: Next.js and Nuxt 3 each have their own mechanism for keeping code on the client, while a Vue single-page app (SPA) needs no special handling.